**Everything I tell an AI vanishes when the chat ends, right?**

That holds for only part of it. Claude Academy's tutorial "What does AI know about me?" explains that different pieces of what you share with an AI last for different lengths of time. Some of it does last only as long as the conversation. Another portion persists inside the product, and a little could reach further still. It would be just as mistaken to assume that everything you type is kept or travels onward, since the tutorial says that only a little could reach further. The 5-minute video shows the four places where your information can end up.